Before launch, a developer reviews the first draft of a murder mystery party game generator that calls Claude Fable 5.2 (`claude-fable-5-2`) from Java. The draft assumes that if a request is declined, the platform will try another model on its own.

It won't unless asked. Refusal fallbacks on the Claude API, which pass a refused request to another model, are opt-in. Without them a refused request simply stops. New `claude-fable-5-2` code should include the server-side `fallbacks` parameter by default. The parameter is in beta: it needs the beta header `server-side-fallback-2026-07-01` and goes on the beta messages call, `client.beta().messages()`.

```java
import com.anthropic.models.beta.AnthropicBeta;
import com.anthropic.models.beta.messages.MessageCreateParams;

MessageCreateParams params = MessageCreateParams.builder()
    .model("claude-fable-5-2")
    .maxTokens(16000L)
    .fallbacksDefault()
    .addBeta(AnthropicBeta.SERVER_SIDE_FALLBACK_2026_07_01)
    .addUserMessage("Draft the clues for act two.")
    .build();
```